Three days into the launch week of Claude Fable 5.2, a grant writer on a standard Team seat has used up her included Fable allowance, and her application is only half drafted. She is considering switching models in the middle of the job.

She may have a Fable limit reset available. This gives back the weekly usage spent on Fable models and refills the five-hour limit if the account has one. Under the launch offer, Pro plans and standard seats on Team plans get one such reset alongside their week of included Fable models. Paid billing must have been in place before November 9, 2026 at 10:00 am PT. For her Team seat, that means the organization's billing, and she must have joined the organization before then.

To use it, she selects "Reset for free" under Limit resets. It expires on November 16, 2026 at 11:59 pm PT.